The example 200 response of Get Session (Amazon Bedrock), the beta Claude API endpoint that retrieves a Managed Agents session, contains these top-level fields: `id`, `agent`, `archived_at`, `budget`, `created_at`, `created_by`, `environment_id`, `metadata`, `outcome_evaluations`, `resource_arn`, `resources`, `stats`, `status`, `title`, `type`, `updated_at`, `usage`, `working_directory` and `execution_identity`. In that example, `id` is `sesn_011CZkZAtmR3yMPDzynEDxu7`, `status` is `idle`, and `working_directory` is `/mnt/workspace`.